**What AWS permissions are needed to make a KMS key for Claude CMEK? We also restrict KMS by IP.**

Two permissions are required on the AWS side to set up a customer-managed encryption key (CMEK) for Claude Platform or Claude Enterprise: `kms:CreateKey`, to create the key, and `kms:PutKeyPolicy`, to set its key policy. The key policy is how Anthropic gets access to the key.

Your IP restriction needs attention as well. Any such restriction on AWS KMS access has to allow Anthropic's outbound IP addresses, so add them before you begin.